**Hiding the reasoning did not lower the bill**

A small team runs a tax-form helper on the Claude API. To trim spending, they stopped the model's reasoning text from coming back in responses, expecting to pay only for what they received. The cost did not drop.

This is how thinking is billed. Thinking is the work that Claude does before it answers, and the `display` setting governs how much of it you see. You pay for the full thinking with any `display` value, including `"omitted"`. Hiding the text changes what the response shows, while the thinking behind it is still charged in full.

The benefit of `"omitted"` is speed in a stream, where the answer can start sooner. The setting that determines how many tokens Claude spends on the whole response is effort, which includes how often and how deeply Claude thinks.